A warning that names a tool and states why it was rejected is what an MCP client should write to its log after excluding that tool from `tools/list` over a bad header annotation. The annotation is `x-mcp-header`, which designates tool parameters for copying into HTTP headers on the Streamable HTTP transport. This SHOULD-level guidance appears in Model Context Protocol proposal SEP-2243, created on 2026-02-04 and Final in status, which is preserved as accepted and omits subsequent changes to the protocol.